`zoom-docs-mcp` is the dedicated MCP server for Zoom Docs in the Zoom plugin for Claude. It exposes two documented tools, one that creates a document from Markdown and one that retrieves a document as Markdown:

```
create_file_with_content
get_file_content
```

The plugin's tool reference warns readers not to rely on older examples that send Docs creation through the main `zoom-mcp` server, since Zoom Docs now have this separate server in the plugin.